At least 128 bits of randomness is the requirement that Anthropic Sandbox Runtime (srt) sets for the id behind an allow list belonging to a single command. Counters, timestamps and anything computed from the command text are ruled out. The reason lies in how connections are attributed: the sandboxed client supplies the proxy username itself, and the proxy reads the invocation from that username. The only link between a connection and its list is therefore this value, the `commandId`, which can be generated with `randomBytes(16).toString('base64url')` from `node:crypto`.